Anjali maintains a Terraform module that reports on her startup's agents. She has to read the rule that governs memory tool execution in two places, per tool and as a default, and hopes one piece of logic can handle both.

It can, because the shape is the same. In the `anthropic_beta_bedrock_agent` data source, which reads a Managed Agents agent on Amazon Bedrock in the public-beta Anthropic Terraform provider, `permission_policy` is the permission policy for tool execution. It appears at two paths in the memory toolset:

```
tools.memory_toolset_20261030.configs.permission_policy
tools.memory_toolset_20261030.default_config.permission_policy
```

At both paths it has three read-only nested attributes: `always_allow`, `always_ask` and `auto`. Each is an Attributes object, not a string or a Boolean, and the schema lists no fields inside any of the three, so Anjali has no documented subfields to read from them.